Darnell administers identity for an engineering contractor whose Microsoft Entra tenant is in GCC High. He is letting engineers log in to the company's LLM gateway from Claude Desktop with their work accounts, and the setup notes from a colleague at another company all use `.com` addresses.

Claude Desktop gateway single sign-on uses different addresses for tenants in GCC High or DoD. Darnell registers the application at `https://entra.microsoft.us`, and he writes `login.microsoftonline.us` wherever the standard Entra steps show `login.microsoftonline.com`. The **Issuer URL** in the app therefore becomes:

```text
https://login.microsoftonline.us/YOUR_TENANT_ID/v2.0
```

The same substitution applies to the key URL and the issuer in the gateway's token validation settings.

The sign-in method is also fixed for these tenants. GCC High and DoD tenants sign in through the system browser, not the OS identity broker, so Darnell plans for browser sign-in.